**What do most clients with a dedicated skill-activation tool actually return to the model?**

Most return the body only. Among existing Agent Skills implementations that use a dedicated activation tool (a tool that takes a skill name and returns its content), the majority strip the YAML frontmatter from `SKILL.md`. The sequence goes like this: during discovery, the harness pulls `name` and `description` out of the frontmatter, and when the skill is activated, it returns only the markdown instructions with the frontmatter parsed and removed.

This is the common choice rather than a requirement. Returning the full `SKILL.md` with its frontmatter is valid for a dedicated tool too, and both approaches work in practice.